A custom artifact, an interactive page that Claude builds from scratch, can be started from any Claude conversation in three steps. First, describe what it is for and, if a problem is behind it, what gets in the way. Second, let Claude interview you. Claude often asks a few questions first, such as who will use the page and what it needs to show, and you should ask for that interview if it doesn't happen. Third, once the idea is clear, request the build directly, for example "Build this as an artifact."